`ai-tool-handoff` is a skill in the corporate-legal plugin of Anthropic's `claude-for-legal` GitHub repository. It detects when Luminance, Kira or a similar bulk-review tool is in use, hands high-volume clause extraction off to that tool, and then quality-checks (QAs) the results. How closely the results are checked depends on the trust level recorded in the practice profile at `~/.claude/plugins/config/claude-for-legal/corporate-legal/CLAUDE.md`.